A logistics team moves its shipment-tracking agent from the Claude API to Amazon Bedrock without editing the tool configuration. Commands that always ran immediately are now sometimes refused or held for approval, and the developer suspects a broken deployment.

The cause is a different default. In Claude Managed Agents, a permission policy controls which tool calls can run. On Amazon Bedrock, where Managed Agents is in beta, an agent toolset or MCP toolset that a request sends with no permission policy gets `auto`, or `always_ask` where `auto` isn't available. With `auto`, the server decides whether to allow a call, deny it, or ask you. With `always_ask`, each call waits for approval. The Claude API default is `always_allow` for the agent toolset and `always_ask` for MCP toolsets.

The Bedrock default applies only when no policy is sent, so the team can name a policy in `default_config.permission_policy` on each toolset entry.